**Components that the upgrade owner didn't build**

The engineer upgrading a water utility's meter-query assistant inherited a database pooler from one team and a firewall that filters by URL path from another. Neither is part of self-hosted Claude Managed Agents, so it's tempting to ignore them. Both can break the move to 0.20.0.

On the database side, an upgrade from 0.17.0 or earlier calls for checking any connection pooler and any hand-written connection strings. Certain forms stop the migration, which is the upgrade's change to the database schema, or stop the server.

On the network side, an upgrade from 0.16.0 or earlier calls for following the platform's steps for proxies, firewalls with path rules, and model gateways. Do that before upgrading and also before changing a proxy. Skipping it can make requests fail and can cause sessions to lose files.